**Q: I'm pretty new to selling online and keep hearing I need popups and emails and some way to win back people who leave their carts. A friend said the WooCommerce Sales & CRO - Automations.app plugin helps you plan that stuff and also check whether it works. Is she right?**

Your friend has it right. The Claude marketplace listing for WooCommerce Sales & CRO - Automations.app describes two steps for a WooCommerce store. First you plan, and the listing names four things to plan: popups, signup forms, email campaigns, and cart recovery. Then you test which of the changes drive more sales and profit. Both measures are named, so the testing looks at profit as well as sales.